Client code can write its own recap and still avoid invalid thinking, provided it gives up the recent turns. On Claude models with preserved thinking, Claude Sonnet 5.6 for instance, trouble arises when thinking blocks are sent after a summary that replaced the messages they followed. If the new Claude API request includes no earlier thinking at all, nothing can fail the prefix check, and reasoning generated later remains valid. The shape that achieves this is one user message holding only the summary and the next instruction.